**Thread archiving with `threads.archive` in the Python SDK**

The `archive` method under `client.beta.sessions.threads` retires a session thread, the place where one agent of a Claude Managed Agents (beta) multiagent session does its work. Calling it is optional and is meant for a thread that has completed its task. The benefit is capacity: the archived thread gives up its place under the cap of 25 child threads per session. The thread must be `idle`, and a workflow run's threads can't be archived while their run is open. The thread ID is passed positionally and the session ID by keyword.

```python
archived = client.beta.sessions.threads.archive(thread.id, session_id=session.id)
print(archived.status, archived.archived_at)
```